**If plain text is allowed, why wrap the bad input?**

The Claude API accepts non-JSON `content` in a tool result, so an application could describe a parse failure in any form. When fine-grained tool streaming, which sends tool input unvalidated, delivers arguments that do not parse, two goals favor more structure: leaving Claude in no doubt that invalid JSON arrived, and retaining the exact original string so a developer can debug it later. A JSON object with one key meets both goals, and `INVALID_JSON` is such a key. Strict tool calls that stay open are dropped from the following request instead of being wrapped.